**Q: Does `allowed_hosts` carry over when I move from a cloud environment to a sandbox I run myself?**

It doesn't. In Claude Managed Agents (beta), `limited` networking and its `allowed_hosts` list, which restrict where sandbox code can connect, apply to cloud environments. For a self-hosted sandbox, you put the equivalent limits on its traffic in your own firewall.

One gap remains after the firewall rules are in place: the firewall does not limit the MCP servers that an agent declares. Review each of those servers, and also review any MCP servers that your application sets for a particular session.